An engineering manager at a fintech firm wants a weekly dashboard of how much her developers use Claude Code. She searches the Claude Console for a screen devoted to it and starts drafting a script to pull coding-specific analytics.

Her company runs on Claude Platform on AWS, where Anthropic operates the service and AWS handles access and billing. The Claude Code Analytics API is not currently available there, so the script has nothing to call. The Claude Code workspace, which comes with automatic rate limits, isn't available on this platform either, and she shouldn't plan around those limits.

The activity is still visible. On Claude Platform on AWS, Claude Code usage appears in the general usage view, with no dedicated screen, so that view is where her weekly numbers have to come from.